End conditions for Claude Developer API keys vary by key type:

- **Personal key:** stops working once its owner leaves the organization or is removed from it.
- **Service account key:** stops working once the service account is archived.
- **Workspace key (legacy):** stops working once its workspace is archived.

Scope adds two more triggers. If a personal or service account key is scoped to one workspace, it also stops when its owner loses access to that workspace or when the workspace gets archived.